**Arguments to the Python `work.poller()` loop**

`client.beta.environments.work.poller()` claims sessions on the host for per-session sandboxes in self-hosted Claude Managed Agents (beta). The Python pattern passes it three arguments:

```python
environment_key = os.environ["ANTHROPIC_ENVIRONMENT_KEY"]
environment_id = os.environ["ANTHROPIC_ENVIRONMENT_ID"]
async with AsyncAnthropic(auth_token=environment_key) as client:
    async for work in client.beta.environments.work.poller(
        environment_id=environment_id,
        environment_key=environment_key,
        auto_stop=False,
    ):
        await launch_container(work)
```

`environment_id` and `environment_key` are read from the host's environment variables, and the key also serves as the client's `auth_token`. `auto_stop=False` means the launched sandbox owns the stop call. `launch_container` is your own function, and it must not forward the key into the sandbox.